When a senior leader leaves or is replaced, the position of the people below that leader can change. Someone hiring might ask Claude who is in play after such a leadership change, or ask about executive departures. The Lusha Talent Sourcing plugin for Claude has a skill intended for those questions, one that finds the people whose position changed for this reason. Its name is leadership-change-sourcing.